It is the busiest quarter of the year at an accounting firm, and Dev, the Claude Enterprise admin, wants no interface changes until the filing rush ends. His plan is simply to leave the settings alone.

Doing nothing would not hold things still. The unified Claude experience, which merges Chat and Cowork into one experience on web, desktop, and mobile, is generally available for Claude Enterprise organizations and turns on by default if admins take no action. The date it does so is given in the organization's general availability email. To opt out for now, Dev goes to Organization settings > Capabilities and selects Keep disabled. Capabilities is also the page where an Owner or Primary Owner turns on the setting, named Chat and Cowork unified, once the firm is ready.